The shared company profile of Anthropic's `claude-for-legal` plugins holds nine items, according to the `cold-start-interview` skill of the `ai-governance-legal` plugin: practice setting, company name, industry, what the company sells, size, jurisdictions, regulators, risk appetite and escalation names. The skill says these should not be re-asked once the profile exists. Questions specific to a plugin, such as playbook positions, review framework, house style and supervision model, stay with each plugin.